A new request type was among the options that SEP-1034, the Model Context Protocol (MCP) proposal created on 2025-07-22, considered for elicitation forms with default values. Elicitation lets a tool request information from a user on demand. The idea was a separate request dedicated to forms that carry defaults. The proposal rejected it on the grounds that it would fragment the API. Defaults instead became an optional `default` field in the primitive schemas, and the proposal's example still uses `elicitation/create`. As a Final SEP, it records the accepted design, while the current specification is authoritative.